**Fallback credit reasons about model, origin and availability**

The `reason` in `usage.fallback_credit`, the outcome object of Claude Platform's fallback credit beta, can take these values when a refusal's token doesn't redeem.

| `reason` | Meaning | Fix within the 5 minutes |
| --- | --- | --- |
| `invalid_target_model` | The model isn't a permitted fallback model for this refusal | Use a permitted one |
| `wrong_organization`, `wrong_workspace`, `wrong_platform` | The token was issued somewhere else | Retry from where the refusal came |
| `temporarily_unavailable` | The token couldn't be checked | Send the same request again |